**Why human-run exposure management falls behind: Kai's problem statement**

Continuous Threat Exposure Management (CTEM) is the security industry's process for identifying, prioritizing, validating, and remediating exposures. It was the industry's answer to the backlog of findings that security scanners produce inside large enterprises. The case study on the cybersecurity startup Kai, published on claude.com, argues that CTEM has a structural weakness: it was designed to be executed by humans. Any phase that depends on human investigation or coordination becomes a bottleneck, and a vulnerability stays exploitable for as long as the cycle is stalled.

Two pressures make the weakness acute. The first is volume. Damiano Bolzoni, Kai's co-founder and CTO, said that "A skilled security analyst can thoroughly investigate 10 to 20 vulnerabilities per day," while Kai's customers "were sitting on millions of findings." The second is speed. By the case study's account, AI has shrunk the window between a vulnerability's discovery and its exploitation from weeks to hours, and sometimes minutes. The resulting time gap is exploitable, and human-led workflows alone cannot close it.

Kai, based in North America, set out to run every CTEM phase autonomously, as fast as attackers move and as accurately as a senior analyst. The obstacle was distilling intelligence from unstructured data at scale. The company therefore needed a model that could produce analyst-grade intelligence across millions of signals without giving up the accuracy that makes the output actionable. Its AI-native platform for autonomous defense uses Claude as the analysis layer, and it investigates, triages, and remediates findings autonomously across application security, enterprise and infrastructure.